The `enabled` setting of a Claude Tag channel resource in Terraform is the right control for switching Claude off in one Slack channel. Leave the resource in place and set the value to `false`:

```hcl
resource "anthropic_beta_claude_tag_slack_channel" "incidents" {
  slack = {
    workspace_id = "T01ABCD2EFG"
    channel_id   = "C0123456789"
  }

  settings = {
    enabled = false
  }
}
```

Keep any other wanted settings in the block, because Terraform clears most omitted ones. Destroying the resource doesn't reliably turn Claude off: a removed channel inherits whether Claude is on, so Claude can return. The Claude Tag API behind the resource is in beta, for Claude Enterprise organizations only.